Ranked, verified findings on one StoreConnect theme path, one template or one page URL are available through a slash command in the Claude marketplace plugin StoreConnect Agent Skills. The catalog of checks and the rubric for severity are found by loading the `storeconnect-theme-review` skill. The command that carries out the audit is `/sc-theme-review`.